Mei is rolling out Claude Code sign-in rules at a startup where some laptops are months behind on updates. Her policy file names the sign-in method but not the organization, which she set only at claude.ai. She wonders whether the organization rule reaches anyone.

It does. On a machine with an MDM policy or managed settings file, Claude Code takes login keys from that policy or file. For `forceLoginOrgUUID`, and for `forceLoginMethod` set to `"claudeai"` or `"console"`, the value in remote settings applies if the policy or file omits the key. Her file contains only this:

```json
{
  "forceLoginMethod": "claudeai"
}
```

The method comes from the file, and the organization comes from remote settings. The older laptops need one more step: until every client runs Claude Code v2.1.299 or later, Mei should set these keys in server-managed settings from claude.ai as well.